**Our config sync tool writes `null` for any feature flag that's off. Is that safe for `workflows` on a Managed Agents agent?**

It does the opposite of what you intend. In the `multiagent_20261001` block of a Claude Managed Agents (beta) agent, `null` means "put this member back to its default". The default for `workflows`, the setting that lets the agent write and run dynamic workflows, is enabled. An `agents.update()` carrying `workflows: null` therefore leaves the feature on.

Have the tool send the explicit disabled type as the `multiagent` value instead:

```json
{
  "type": "multiagent_20261001",
  "workflows": {"type": "disabled"}
}
```

Dynamic workflows then stay off until a later update turns them on again. A subsequent sync that writes `null` counts as such an update, so fix the mapping in the tool itself.